**Q: Hi! I'm pretty new to this. My app calls the Claude API and has started getting 429 errors back, and now I'm worried that our limit is just too low for what we're building. What should I look at first?**

Start with your organization's usage tier, which you can find at Settings > Limits. The usage tier is the level that decides your Claude API organization's rate limit, so it tells you which limit applies to you right now. That limit isn't necessarily permanent: the tier climbs automatically from Tier 1 up to Tier 4 as your organization reaches certain thresholds while using the API. The Rate limits page in the Claude docs offers more information, and if you want custom rate limits, contact Anthropic's Sales team.